Rakuten's augmented workflows with Claude Code include two that Anthropic's case study on the company lists by name. AI-powered code review provides instant feedback on pull requests, improving code quality and development speed. Parallel development runs multiple Claude Code sessions simultaneously to eliminate bottlenecks and accelerate feature delivery. The case study says teams ship features in days instead of weeks with these workflows.